# Worked example: reading a memory on Google Cloud (Anthropic managed)

A developer keeps project notes in a memory store and wants to read one note through the beta Retrieve a Memory endpoint on Google Cloud (Anthropic managed). She has a Google Cloud project, a workspace ID, the store's `memstore_...` ID, and the note's `mem_...` ID, each held in a shell variable.

On this platform the project and the workspace go into the URL, ahead of `/invoke/v1/memory_stores/...`, and the location segment is `global`. The bearer token is an access token printed by gcloud:

```bash
curl https://claude.googleapis.com/v1/projects/$ANTHROPIC_GOOGLE_CLOUD_PROJECT/locations/global/workspaces/$ANTHROPIC_GOOGLE_CLOUD_WORKSPACE_ID/invoke/v1/memory_stores/$MEMORY_STORE_ID/memories/$MEMORY_ID \
    -H 'anthropic-version: 2026-10-21' \
    -H 'anthropic-beta: agent-memory-2026-07-22' \
    -H "Authorization: Bearer $(gcloud auth application-default print-access-token)"
```

The shell runs `gcloud auth application-default print-access-token` first and substitutes its output into the `Authorization` header. No `anthropic-workspace-id` header appears in this request, and the workspace ID sits in the URL path.

The endpoint returns a `BetaManagedAgentsMemory` object, which describes one text document and the path it occupies in the store. Going by the documented 200 response, she finds these fields:

- `content` holds the note's text, and `path` gives its location.
- `id`, `memory_store_id`, and `memory_version_id` are the identifiers.
- `created_at` and `updated_at` are timestamps in a format like `2019-12-27T18:11:19.117Z`.
- `content_size_bytes` and `content_sha256` give the size and hash of the text.
- `type` has the value `"memory"`.

She prints `content` and saves `content_sha256`, because the hash is always set and lets her notice later edits.